A startup founder wants to launch in two new countries this quarter and hesitates to rely on machine translation for her storefront. She asks how other companies became comfortable doing so.

Etgar Bonar, CMO at the localization platform Lokalise, explained it in terms of trust in the company's case study on claude.com: "Our customers can now enter new markets faster using AI translations because they trust that with proper context provided to our AI engine, they'll see human-like quality for at least 80% of their translations."

His statement has a condition. The 80% level of human-like quality assumes that proper context is provided to Lokalise's AI engine, which Claude helps power. Additional context is also one of the factors Lokalise's orchestration platform uses when selecting the best translation among several models' outputs.